**Set `limit`, added `token_type` to my cost query, and the page came back with more rows than I asked for. Why?**

`limit` doesn't apply to that dimension. The cost endpoint of the beta Usage and Cost Analytics API (`GET /v1/organizations/analytics/cost`) has two dimensions that the usage endpoint lacks. `group_by[]=cost_type` expands each row into one row per cost type, such as `tokens` or `web_search`. `group_by[]=token_type` expands token cost into one row per token type, such as `cache_read_input_tokens`.

With either one in the query, a page can hold more than `limit` rows, so don't size your handling on that number. These two are also exempt from the cap of five `group_by[]` dimensions, which means you can add both on top of five others.